**Factors behind HD quality in Zoom SDKs**

The HD Video Resolution guide in the partner-built Zoom plugin (Anthropic's knowledge-work-plugins repository) says that HD video quality in Zoom SDKs depends on four factors: container or viewport size, network bandwidth, SharedArrayBuffer support and concurrent stream limits. It marks the first as critical, because resolution is automatically adjusted to the rendered container size. When the container is smaller than the required dimensions, the video scales down automatically.